**Q: Before we submit our App Attest app, which uses Claude Fable 5.2, is there anything about stored conversations we ought to tell users?**

Yes. Claude Fable 5.2 is a Covered Model, as is Claude Opus 5.6, and Covered Models require 30-day data retention. Whenever your iOS or macOS app calls one of them through App Attest, Anthropic retains the request and the response. The retained request includes the earlier messages it contains, not only the newest one.

Declare this retention in two places: your App Store privacy details and your privacy policy. Updating only one of them leaves the disclosure incomplete.